**Q: If I point my existing Anthropic Terraform config at a different organization, the provider will always refuse, right? So it's safe to try?**

Don't count on a refusal every time. After you switch organizations, the Anthropic Terraform provider can stop with this error:

```text
Resource belongs to another organization
```

There is a second possible outcome, though. The plan might propose creating a resource again. If you apply such a plan, the original resource is left outside Terraform. So read the plan after an organization switch and look for create actions on resources that you already have before you run `terraform apply`.